An internal search tool at a shipping-container leasing company answers questions such as "which team is Priya on?" The developer wants to index everything about people in the company's Claude Enterprise (claude.ai) organization and never change any of it. His first plan is a key with several read scopes combined.

One scope is enough. An Enterprise Admin API key with the read-only `read:org_audit` scope can call every user management `GET` endpoint in the Admin API: members, invites, groups, group members and custom roles. Otherwise the indexer would need `read:members` for members and invites and `read:rbac_groups` for groups. With the key in `ANTHROPIC_API_KEY`, the Python SDK lists members:

```python
client = anthropic.Anthropic()

users = client.organization.users.list(limit=20)

for user in users:
    print(f"{user.id}: {user.email} ({user.role})")
```

Inviting, removing or regrouping people needs a write scope, which this key lacks.